**Q: We've built several in-house Claude Code plugins. Is there a better way to distribute them than posting setup instructions and hoping each developer follows them?**

Yes. Your organization can stand up an internal plugin marketplace, a place from which developers install Claude Code plugins, as they do from the official Anthropic plugin marketplace. After it exists, check the marketplace reference into `settings.json`. The marketplace is then auto-added for every developer, so nobody has to add it by hand.

Because plugins bundle LSPs, MCPs, skills, agents, and custom hooks, an internal marketplace can carry any of those pieces for your teams. Developers run `/plugin` in Claude Code to get started.